**Identifying the model that declined in a fallback hop**

A caller who sends a model alias in the top-level `model` parameter of a beta `POST /v1/messages` request will see the same alias reported back if that requested model runs and declines; a canonical string is echoed unchanged too. If the model that declines is itself a fallback model, it is reported by canonical id instead. These values appear in `from.model` on the response's `fallback` content block, where `from` has the type `BetaFallbackInfo`.